Configuration-level fixes, with no logic changes, are what LEARNINGS.md says a new fork needs in order to deal with the hardcoded values and structural issues left in the code. The fixes are not optional, since until they are made the project can be used only by its original author. This assessment opens "Part 4: Required Code Changes for Open Source / New Forks" in the deployment notes of Anthropic's archived riv2025-long-horizon-coding-agent-demo repository.